`scope_id` is the Files API list parameter that narrows results to a single Claude Managed Agents (beta) session. Over REST it is the query parameter `?scope_id=<session_id>`. The value must be the ID returned by `sessions.create()`, such as `sesn_011CZx...`, passed verbatim because the API validates the prefix. In the TypeScript SDK:

```ts
client.beta.files.list({
  scope_id: session.id,
  betas: ["managed-agents-2026-04-01"],
});
```